"Safe to repeat" is the design goal for long-running tools on a Model Context Protocol (MCP) server behind a Claude Enterprise MCP tunnel. Calls through the tunnel can be interrupted, so a slow tool should tolerate being run again. As an example, a tool that rebuilds an internal search index should leave the index in a correct state whether it is called once or twice.